GitLab and Midjourney were named as early customers in Anthropic's September 10, 2024 announcement of the Claude Enterprise plan. Anthropic said that customers like these had used Claude for Work across a variety of tasks and stages of work. The tasks it listed were brainstorming, streamlining internal processes, creating and translating content, and writing code.